A news-digest service wants to compare this year's Claude spending with its 2025 figures. Claude Platform's beta Usage and Cost Analytics endpoints under `/v1/organizations/analytics/` can't reach that far, since their `starting_at` must be on or after 2026-01-01 and within the last 456 days.

The legacy Admin API reports have no date floor. `GET /v1/organizations/usage_report/messages` and `GET /v1/organizations/cost_report` are still supported, and they are the ones to use for dates before 2026-01-01 or more than 456 days back. They aren't in the SDKs, so call them with raw HTTP.

Availability depends on the platform:

| Platform | Legacy reports |
| --- | --- |
| Console organizations | Both |
| Claude Models on Google Cloud (Anthropic managed) | Usage report only |
| Claude Platform on AWS | Neither |

As a Console organization, the news service can read 2025 dollars from `cost_report`.